**What to expect before adopting Zoom GraphQL**

An explicit signup at https://beta.zoom.us/key/GRAPHQL comes first, as access depends on it. After that, a developer should expect that some endpoints offered over REST are missing, that features may change, and that the documentation covers less than REST's does. Coverage, stability, access and documentation are the four headings under which the partner-built Zoom plugin (anthropics/knowledge-work-plugins), in its GraphQL reference, lists the beta limitations of the Zoom GraphQL API.